**"All domains" is selected, yet the download still fails**

An economist picked the broadest network option he could find, expecting Claude to pull tables from a statistics bureau's website. In his chat, packages install without trouble, but the bureau's site stays out of reach.

This is how Claude Science in Claude treats the virtual machine that runs code on your own computer. In a chat, **Any website** and **All domains** let the virtual machine reach only package sites. In a Cowork task, the same options open other sites too.

For chats, he should list the specific sites he needs instead. He adds the bureau's site in **Settings > Capabilities** and starts a new chat. On Team and Enterprise plans, an Owner adds it in **Organization settings > Capabilities**. Adding sites needs Claude desktop app version 19.9903.1 or later.